Priya manages developer tooling at a logistics company whose GitHub organization keeps adding plugin repositories. Every time a team publishes another one, she edits the Claude Code policy file to approve it by name, and the list has grown long.

An owner wildcard removes that chore. In Claude Code's managed settings, a marketplace entry of type `github` whose `repo` value has the form `"<owner>/*"` matches every repository under that GitHub owner, so one line stands in for the whole list.

Two limits apply. The wildcard is understood in only two keys: `strictKnownMarketplaces`, the allowlist of plugin marketplace sources users may add, and `blockedMarketplaces`, the blocklist. It also requires Claude Code v2.1.223 or later, so Priya checks that her developers' machines run at least that version before she collapses the list.